A solutions engineer is preparing a trade-show demo in which visitors talk into a browser microphone and see text accumulate on screen. He has the upload loop working but does not know how long each slice of audio should be, or how many uploads to run at once.

His approach is pseudo-streaming with Zoom AI Services Scribe: short microphone chunks are uploaded through an async wrapper around fast mode, polled for completion and appended in sequence. The `scribe` skill in the Zoom plugin for Claude recommends this starting cadence:

- chunk size: `5 seconds`
- acceptable range: `5-10 seconds`
- in-flight chunk requests: `2-3`

He would begin with 5-second chunks and keep two or three requests outstanding at a time. The skill offers these values as a starting point, and it treats the whole pattern as a fallback for demos and not the preferred production architecture.